**After I send `user.define_outcome` to a Claude Managed Agents session, I assume I follow up with a message saying "go ahead"?**

Don't. The agent starts working on receipt of the `user.define_outcome` event, so a kickoff `user.message` should not be sent as well. The event's `description` string is the task itself, for example "Build a DCF model for Costco in .xlsx", and the agent works toward it while a grader scores each iteration against the event's `rubric`. One exception exists in Managed Agents (beta): a generally worded outcome such as "fixes the reported bug" needs the bug report, sent as a `user.message` ahead of the outcome in one `initial_events` array.